A support engineer at a music-lesson marketplace gets a ticket from a teacher asking how long a particular lesson ran and how many people attended. The lessons run on Zoom Video SDK, and he has the session's id.

The Zoom plugin's minutes-calculation guide (`anthropics/knowledge-work-plugins`) retrieves these details with a GET request to `https://api.zoom.us/v2/videosdk/sessions/{sessionId}`, sending the access token in an `Authorization: Bearer` header:

```javascript
const axios = require('axios');

async function getSessionUsage(sessionId) {
  const response = await axios.get(
    `https://api.zoom.us/v2/videosdk/sessions/${sessionId}`,
    {
      headers: { 'Authorization': `Bearer ${accessToken}` }
    }
  );

  return {
    sessionName: response.data.session_name,
    startTime: response.data.start_time,
    endTime: response.data.end_time,
    totalMinutes: response.data.duration, // Total session minutes
    participantCount: response.data.participant_count
  };
}
```

The sample reads five fields: `session_name`, `start_time`, `end_time`, `duration` and `participant_count`. The `duration` value is total session minutes, so `duration` and `participant_count` together answer the teacher's two questions.